MessageStart, MessageDelta and MessageStop are the three event types in a Claude API stream that describe the message as a whole. MessageStart signals that a new message is being sent. MessageDelta signals that the current message is complete. MessageStop marks the end of information about the current message. The generated text itself travels in a different event type, ContentBlockDelta.